Changing how Claude Tag is configured on a Slack channel or a whole Slack workspace, tracing where a channel's applied settings come from, and attaching Access bundles all became API operations on October 23, 2026. A Claude Enterprise organization could perform them in beta by sending the `experimental-claude-tag-2026-10-21` beta header to endpoints under `/v1/organizations/claude_tag/`. A Claude Platform (Claude Console) organization could not use them. Together these endpoints make up the Claude Tag API.